# The Federation Rule Object Returned by an Update

A federation rule in the Claude API is an authorization rule that binds an external OIDC identity to Anthropic. It evaluates a set of match conditions and mints an OAuth access token for a target. The beta endpoint `POST /v1/organizations/federation_rules/{federation_rule_id}` partially updates such a rule. It requires an OAuth access token with the `org:admin` scope, obtained from `ant auth login --scope org:admin` or from a workload identity federation rule. Admin API keys are not accepted.

When the update succeeds, the API answers with HTTP 200 and the rule itself, a `BetaFederationRule` JSON object. Its `type` field holds `"federation_rule"`, and in the reference example its `id` starts with `fdrl_`. This excerpt shows the core of the object:

```json
{
  "id": "fdrl_01SDCCSbTxrXDpWc1phhtcfK",
  "type": "federation_rule",
  "match": {
    "audience": "audience",
    "claims": {
      "foo": "string"
    },
    "condition": "condition",
    "subject_prefix": "subject_prefix"
  },
  "target": {
    "service_account_id": "svac_01SDCCSbTxrXDpWc1phhtcfK",
    "type": "service_account",
    "service_account_name": "service_account_name"
  }
}
```

Two nested objects describe what the rule does. The `match` object holds the conditions: `audience`, `claims` (a map from names to strings), `condition` and `subject_prefix`. Every matcher field that is populated must pass. The `target` object says whom the token is minted for. It is currently always a service account, so its `type` is `"service_account"`, and it carries a `service_account_id` (prefixed `svac_` in the example) and a `service_account_name`.

Both `match` and `target` are replaced as whole objects when an update sets them.